**Counting entries in an EFS allow list: seven plus one**

Reviewing a colleague's policy change for Enterprise Frontier Safeguards (EFS, beta) customer-owned storage on Google Cloud? Where IAM grants are limited to organization members (domain-restricted sharing), the count should reach eight. One entry is the account that uses the bucket's key: the project's Cloud Storage service agent, `service-<project number>@gs-project-accounts.iam.gserviceaccount.com`. The remaining seven are Anthropic accounts ending in `@anthropic-storage-us.iam.gserviceaccount.com`, named `anthropic-efs-review`, `anthropic-efs-transcripts`, `anthropic-efs-verify`, `anthropic-efs-media-erasure`, `anthropic-efs-maintenance`, `anthropic-efs-read` and `anthropic-efs-ingest`.